The `Authorization` header on the token request in the Zoom plugin's S2S (Server-to-Server) OAuth with Redis example uses the Basic scheme. Its value is the base64 encoding of the client ID and client secret joined by a colon:

```javascript
'Authorization': `Basic ${Buffer.from(
  `${ZOOM_CLIENT_ID}:${ZOOM_CLIENT_SECRET}`
).toString('base64')}`
```

The example's `getToken` function returns the response data, which contains three fields: `access_token`, `expires_in` and `scope`.